**Glean Dev Docs (Claude marketplace plugin)**

Glean Dev Docs is a plugin listed in the Claude marketplace on claude.com, where it carries the "Anthropic verified" label. Its job is to search the public developer documentation published for Glean. According to the listing, that search covers four kinds of material: APIs, SDKs (software development kits), MCP, and integration guides. All of this documentation is aimed at developers who are building with Glean.